Dev is writing a small generator that turns rows in a spreadsheet into clickable launchers for Claude Code. He needs to know the shape of the URL and what happens for rows where nothing is filled in.

He is building Claude Code deep links, which are URLs that open Claude Code in a new terminal window. Each one starts with `claude-cli://open`, followed by optional query parameters: `q` for the prompt text, and `cwd` or `repo` for the working directory. A blank row can use the minimal form, which opens Claude Code in the user's home directory with an empty prompt:

```text
claude-cli://open
```

A row with a repository and a prompt adds parameters, with the prompt URL-encoded:

```text
claude-cli://open?repo=acme/payments&q=Check%20recent%20commits.
```